With a cloud session's ID in hand, a compliance reviewer needs three more things to read its conversation: a Claude Enterprise organization, a Compliance Access Key scoped `read:compliance_user_data`, and two request headers. Admin API keys cannot substitute, since calls made with them fail with 403 Forbidden.

```bash
SESSION_ID="cse_01WpQrStUvXyZaBcDeFgHjK6"
curl --fail-with-body -sS \
  "https://api.anthropic.com/v1/compliance/apps/sessions/remote/$SESSION_ID/messages" \
  -H "x-api-key: $ANTHROPIC_COMPLIANCE_ACCESS_KEY" \
  -H "anthropic-version: 2026-10-21"
```

The key travels in `x-api-key`, and the version header is `anthropic-version: 2026-10-21`. This GET request targets the remote session messages endpoint of the Compliance API, whose coverage of some products remains in beta.